**Q: In `anthropic_beta_agents`, the coordinator's list of spawnable agents is just a list of ID strings, right?**

No, the entries are structured. In the Anthropic Terraform provider's `anthropic_beta_agents` data source, `items.multiagent.coordinator.agents` is an Attributes List of the agents a coordinator may spawn as session threads. Its nested schema has two read-only attributes, `advisor` and `agent`. Under `advisor` there is a single field, `model` (String), which is the advisor model id. Under `agent` there are two fields: `id`, a String, and `version`, a Number. So an ID string does appear, but it sits one level down, at `items.multiagent.coordinator.agents.agent.id`, next to the numeric version. The advisor side carries a model id and has no `id` or `version` field.